List Federation Rule Workspaces, a beta Claude API endpoint, returns a `data` array of workspace enablements for a federation rule. In the example 200 response, an item has six fields: `created_at`, `created_by_actor_id`, `federation_rule_id`, `type`, `workspace_id` and `workspace_name`. The `type` field carries the value `"federation_rule_workspace"`.

```json
{
  "created_at": "2024-10-30T23:58:27.427722Z",
  "created_by_actor_id": "created_by_actor_id",
  "federation_rule_id": "federation_rule_id",
  "type": "federation_rule_workspace",
  "workspace_id": "workspace_id",
  "workspace_name": "workspace_name"
}
```